**Look-alike messages: three pairs of mail errors on self-hosted Managed Agents**

Several mail errors on a self-hosted Claude Managed Agents server read alike but call for different fixes. They matter because the `mail` settings carry risk detection emails. The messages appear in the server log and in the output of the `check-mail` command.

**Pair one: half of a credential is missing.** The username is the setting `mail.username`, and the password goes in the environment variable `CMA_MAIL__PASSWORD`.

| Message | Missing | Options |
| --- | --- | --- |
| `mail.username is set and the mail password is not` | Password | Set `CMA_MAIL__PASSWORD`, or remove `mail.username` |
| `the CMA_MAIL__PASSWORD environment variable is set and mail.username is not` | Username | Set `mail.username`, or remove the variable |

Either way, the result is both values present or both absent.

**Pair two: sign-in fails.** With `the server answered 535`, correct `mail.username` or the password. With `the server offers no sign-in form this sender can use`, the change belongs on the mail server, where `PLAIN` or `LOGIN` sign-in has to be turned on.

**Pair three: the certificate is refused.** `the certificate is not valid for the configured host` is a naming problem. If the certificate lists `smtp.example.com` and `mail.host` is `relay.example.com`, set `mail.host` to the listed name. `the certificate is signed by an authority this host does not trust` is an issuer problem. Use a certificate from an authority that your server trusts, or make the server trust your own certificate authority.

Each fix is followed by a server restart.